Policy clauses written in plain English have to become rules before a program can enforce them, and those rules have to agree with the fields that the developer has defined in a schema. Anthropic's cookbook "Content policy enforcement with Claude" has Claude write the rules clause by clause, while a static validator tests each one against the schema and returns problems to Claude for correction. The cookbook calls this stage the compiler.